Portfolio managers and client-facing teams have to turn positions, performance and research into material a client can read. Anthropic says Claude takes over that document production, freeing managers for judgment calls, and can enable lower recon error rates, less reporting time and more assets under management (AUM) per advisor. Example jobs include month-end close and reconciliation support, performance decks, LBO model build and review, and portfolio reporting and investment committee memos. These appear under wealth and asset management in "Claude for the financial industry."